**Two different authorization needs in MCP**

Letting a client access a server is one problem, and letting that server get a secret or a third party's authorization for the user is another. The Model Context Protocol (MCP), specification 2026-07-28, solves them with different features. Client-to-server access belongs to MCP authorization. The second need, where the server acts on the user's behalf and sends the user to an external URL, is what URL mode elicitation exists for, and that mode must not be mistaken for a way to authorize the client.